**Is one connection to the primary stream enough to monitor every worker in a run?**

It's enough for status, but not for messages. For each thread of a workflow run, Claude Managed Agents (beta) also delivers these four events on the primary stream, the session's event stream:

- `session.thread_created`
- `session.thread_status_running`
- `session.thread_status_idle`
- `session.thread_status_terminated`

Message events don't follow them there. They remain on the thread's own stream, so reading what a worker says means streaming or reading that thread. If you rely on webhooks, the server sends thread webhooks for a run's thread just as it does for any child thread, although the `workflow_run.*` events themselves trigger none.